**Fetched a chat through the Compliance API: request succeeded, no message content. What happened?**

Look at the chat's `deleted_at` field. If it is populated, a user deleted the chat in claude.ai. The Compliance API does not answer with 404 for such chats. They remain readable, with `deleted_at` set, but their message content is no longer there.

Your code should therefore detect user deletions by reading `deleted_at`, not by waiting for an error. The 404 `not_found_error` with the message `Chat conversation not found` comes from other situations: a hard delete through a previous Compliance API call, removal by the organization's retention policy, or a chat in an organization that the calling key cannot read.